**Reviewing a pull request that uses Claude's structured outputs in TypeScript. The author's comment says `zodOutputFormat()` is what validates the model's reply. Is that accurate?**

The comment credits the wrong function. In the Claude TypeScript SDK, `zodOutputFormat()` works on the schema: it transforms your Zod schema, and its result is what you pass as `output_config.format`. Validation of the reply belongs to `client.messages.parse()`, which checks the response and hands back the parsed value in `response.parsed_output`. That value is typed to match the Zod schema.

```typescript
const Verdict = z.object({ approved: z.boolean(), reason: z.string() });

const response = await client.messages.parse({ // validates the response
  model: "claude-opus-5-6",
  max_tokens: 1024,
  messages: [{ role: "user", content: "Should a 40-word product title be approved?" }],
  output_config: { format: zodOutputFormat(Verdict) } // transforms the schema
});

console.log(response.parsed_output);
```